# Design note: what our Claude Code mod policy depends on

**Context.** Mods are plugins that run code inside Claude Code and can approve tool calls ahead of a permission prompt. Claude Code's built-in guard is a policy mod that sits ahead of users' mods, and we configure it through managed settings.

**Decision 1: turn on `allowManagedModsOnly`.** Without it, users' own mods run. With it set to `true`, hooks run only for our organization's mods and for mods built into Claude Code. Anything else is refused, including a mod that a user installed or named with `--plugin-dir`.

**Decision 2: leave `allowModsToOverrideDenyRules` unset.** In that state, deny rules win over users' mods. Setting it to `true` would let a user's mod that approves tool calls get a call past most of the outcomes that stay in place by default, including a `deny` rule.

**Dependency: the guard has to load.** An option has no effect where the guard is absent. Because we set `prependPlugins` to run our own mod first, the list must also name the guard:

```json
{
  "prependPlugins": ["acme-guard@acme-tools", "sec-default@builtin"]
}
```

An edit that removes `sec-default@builtin` from this list drops the guard, and its options stop applying.

**Failure behavior.** A guard that has loaded fails closed in two cases:

| The guard can't... | Result |
| :- | :- |
| read managed settings | It refuses every user's mod at load |
| check the deny rules for a call that a user's mod approved | It refuses the call |

Support staff should expect refusals in these two cases.